**I haven't touched any settings since turning on matter workspaces in the employment-legal plugin. I assume work on one client's matter won't pull in another client's files?**

That assumption matches the instructions. In the employment-legal plugin of Anthropic's claude-for-legal repository, the practice-level CLAUDE.md has a `Cross-matter context:` flag, and its default is `off`. While it is off, the matter-workspace skill instructs that a skill working in matter A "never reads" files in `matters/B/` for any other matter B. The skill describes this as "the confidentiality guarantee the setting exists to provide." Reading across matter folders becomes possible only when the flag is `on`, and then only at your explicit request.